Every tenant of a white-label booking tool for yoga studios picks a brand color and a typeface, and the tool's theming engine repaints each control on the login page to match. Now the team is adding a "Sign up with Claude" option and wonders whether the engine may repaint that too.

It may not. The Claude buttons for sign-in with Claude and for Linked billing, both part of Claude Platform OAuth, permit two changes to their look: the size, and the choice between the light and the dark button. The font, the colors, and the logo's size compared with the words stay as Anthropic specifies. The theming engine can therefore choose light or dark per studio and scale the button, and it must leave everything else alone.

Claude Platform OAuth is a Beta Service: it can change during the beta and might not be suitable for production use.